**Q: Do I need to open the server's egress to the whole internet before agents can look things up online? This is self-hosted Claude Managed Agents.**

Not for the web search and web fetch tools. Where your inference provider (the service that answers the server's model calls) offers those tools, the provider runs them. Your server opens no connection of its own for a search or a fetch, so these tools add nothing to its outbound rules.

What you do need is a settings change. Both tools start out off, and they remain off until you turn on the web tools in the server's settings. They also depend on the provider offering them.

Shell commands are a separate matter: those run through a worker and use the network access of the worker's sandbox.